To tell Claude which arguments a tool accepts and which of them must be present, a Claude API request describes the tool's input as an object. Each argument gets an entry in a `properties` map, and the mandatory ones are repeated by name in a `required` list. That description is the `input_schema` field, which sits beside `name` and `description` to form a complete tool definition. A Python example used with Claude Sonnet 5.5 requires one string, `topic`:

```python
{
    "name": "news",
    "description": "Get latest news headlines for a topic.",
    "input_schema": {
        "type": "object",
        "properties": {
            "topic": {"type": "string", "description": "The topic to get news about."}
        },
        "required": ["topic"],
    },
}
```